**Q: We've been automating our Claude Tag setup for a while, and one credential keeps getting rejected with `credential_host_restricted`. The hostname is spelled correctly and the service is up. What else could be blocking it?**

Your organization's own network rules are the cause. The Create Bundle Credential endpoint of the beta Claude Tag API, `POST /v1/organizations/claude_tag/bundles/{bundle_id}/credentials`, adds a secret for an outside service to a Bundle. It returns HTTP 400 with `credential_host_restricted` in `error.details.error_code` when the organization has a network rule covering a host in the request. Two kinds of rule trigger it: one that blocks requests to the host, and one that requires approval for them. The state of the service doesn't matter here, because the secret is not tried against the service. Compare the hosts in your request with the organization's network rules.